**Using a plugin archive hosted on the web in one Claude Code session**

When a plugin is available as a `.zip` archive at a web address, Claude Code can fetch it at launch and use it for that session alone. The flag that takes the address is `--plugin-url`. For several archives, repeat it:

```bash
claude --plugin-url https://example.com/a.zip --plugin-url https://example.com/b.zip
```

One quoted value that holds space-separated URLs is an accepted alternative to repeating the flag.